# A conversation with the AWS administrator

Priya is activating an Amazon S3 bucket as customer-owned storage for Enterprise Frontier Safeguards (beta) through the Admin API. Tom administers the AWS account.

**Priya:** Activate failed, and the first `message` starts with "Anthropic could not assume the verify role". Three checks go with that, in a set order. What are the IAM roles called?

**Tom:** None has a fixed name like `anthropic-efs-ingest`.

**Priya:** Good. A new bucket with fixed role names fails this check. I would have had to delete the External Storage, which is the API's record of the bucket, then register a new bucket name and use Anthropic's setup file. Second check: was everything created from that file?

**Tom:** Yes. What's third?

**Priya:** An AWS organization policy that blocks Anthropic. CloudTrail records each time Anthropic assumes one of our roles.

**Tom:** **Event history** shows nothing from Anthropic.

**Priya:** It displays a single region at a time. Switch to `us-east-2`. Records stay there for 90 days with no setup, and each carries a source identity naming the kind of work, which later calls in that session carry too.

**Tom:** Now I see refused requests. Are all of them bad?

**Priya:** No. **Test setup** and the daily check send requests where the external ID or source identity is wrong or absent, and our roles have to refuse them. Look for a refusal that had our external ID and a source identity the role accepts.

**Tom:** There's one.

**Priya:** That isn't expected, and it might be the policy.

**Tom:** I also see no object reads or writes.

**Priya:** Those, and deletes, are S3 data events. They're recorded only with data event logging turned on for the bucket, which AWS bills for.